**Q: Help, my thread says it's running but nothing has shown up in the project chat. Is it frozen?**

Usually it's still working. In a Claude Code project (public beta), Claude doesn't relay every step a thread takes to the project conversation, so silence there is normal. A brand-new cloud thread adds a short wait as well, because it has to provision its cloud environment before Claude begins, which delays the first update.

To check, open the thread itself and look at what it is doing. One thing that does hold a thread up is a permission prompt. If you find it waiting on one, respond to the prompt inside that thread.